# Walkthrough: getting claude.ai plugins into your terminal after upgrading Claude Code

Sam has used Claude Code for a while, has just upgraded to a version that syncs plugins in terminal sessions (v2.1.273 or later), and expects the plugins enabled on his claude.ai account to appear as `<name>@synced`.

**First start: nothing arrives.** Sam signed in on an earlier version, and that sign-in doesn't cover plugins until Claude Code renews it in the background. He could wait for the renewal. To get access sooner, he runs:

```
/login
```

He signs in with his claude.ai account. The plugins don't appear yet, because sync begins the next time Claude Code starts.

**Second start: the notice.** Sam exits and starts Claude Code again. The sync works in the background and finishes after his interactive session has opened. Since it added plugins, he sees `Plugins changed. Run /reload-plugins to activate.` He has two choices: load the change now or leave it for the next start. He wants the plugins now:

```
/reload-plugins
```

The same notice can show when a sync removes a synced plugin.

**Later that session: a new plugin.** With the terminal session still running, Sam turns on another plugin for his claude.ai account. Claude Code downloads it the next time he starts Claude Code. Turning a plugin off on claude.ai mid-session works the same way, with the removal happening at the next start.

**Third start.** The background sync fetches the new plugin. If it finishes after the session opens and the notice appears, `/reload-plugins` loads the plugin in that session.